**Q: Deploying Claude apps gateway on ECS Fargate should be a single `terraform apply` that also builds the container, shouldn't it?**

A: No. The module in `examples/gateway/aws/terraform` of anthropics/claude-code creates the ECR repository but does not build or push the image, so the apply takes two passes. After `terraform init`, run a targeted apply that creates only the repository. Terraform prints a warning about `-target`, and that warning is expected. Next, build the gateway image and push it to the new repository yourself. Finish with the full apply.

```bash
terraform init
terraform apply -target=aws_ecr_repository.repo
# build and push the image
terraform apply
```